**Should I pass a whole upstream payload back to the agent?**

Not if most of it is irrelevant. When your application answers a custom tool call from a Claude Managed Agents (beta) session, extra fields consume context and bury what matters. If the agent asked whether an article is published, return its status plus a stable, meaningful identifier such as its slug or UUID, and leave out opaque internal references and anything that doesn't inform Claude's next step. The practice is known as returning only high-signal information.